`prefix_mismatch_behavior` set to `"drop_block"` comes at a price on Claude Opus 5.6. The setting, placed under `block_binding` in `thinking` and sent with the header `anthropic-beta: thinking-binding-controls-2026-08-01`, discards thinking blocks that fail the prefix check on earlier `system`, `tools` and messages. The request succeeds, but the reasoning in those blocks is missing from it, and output tokens can go up. It is meant as a stopgap. The other choice is to complete the conversation on the model it currently uses, without applying the migration changes.